**Q: New to this. Can I get started with Claude for Manufacturing by just dragging a CSV into the chat?**

You can. The plugin's `onboarding` skill treats a file dragged into the conversation as a valid first-run source. Claude confirms its identity with you the same way as any other file, one at a time, and records its cadence as "manual, not scheduled." That label has a consequence the skill tells Claude to state plainly: scheduled skills such as `morning-plant-pulse` need either a scheduled export or a live connector. The way to move from manual to scheduled is the export request specification, a written spec of the fields, format, naming, landing path and cadence an export should have.